**Watching regulatory feeds with a managed agent**

To keep watch on the Federal Register, agency RSS and TR feeds, Anthropic's legal repository offers a template built from three worker subagents named feed-reader, materiality-filter and digest-writer. A date and a materiality threshold are supplied through a steering event, the message that directs the session:

```
Check feeds as-of <date>, materiality: <threshold>
```

The matching Claude Code plugin is regulatory-legal. In anthropics/claude-for-legal, this Claude Managed Agent template is called `reg-monitor`.